Some organization plugins in Claude appear already installed, while others wait for a person to install them. The difference comes from a choice made by the organization's admin, who distributes plugins, usually through a private marketplace the admin manages. Installing by default puts the plugin in place without anyone having to add it, and making it available leaves the decision to each person. In both cases the plugin is a bundle of files that teaches Claude how to carry out a particular job.